**Q: I've only just started talking to Claude out loud. If I ask it to put together a slide deck while we're speaking, I assume I have to go quiet and wait until it's done?**

No, you can carry on talking. Claude's voice mode lets you give Claude a task and keep the spoken conversation going while it works on that task. Anthropic's examples of such tasks are making a presentation, writing a document, and updating a spreadsheet, so your slide deck fits. Claude can make new documents, presentations, and spreadsheets or update them. Anthropic announced this capability on December 11, 2026 as a beta, on the Pro, Max, Ultra, and Team plans, and the tasks count toward your usage limits.